Picture a support operation whose tickets already pass through a traditional ML automation and that now wants to classify them with Claude. The function that wraps the Claude API call should copy the signature of the existing automation. In that situation the team sets aside the interface Anthropic shows in its ticket routing example, which takes one ticket string and returns a summary and an intent. In Python, that example interface is declared as follows:

```python
def classify_support_request(ticket_contents):
```